Chat replies on a pet adoption site are short greetings, so the developer switched reasoning off. That worked on Claude Opus 5. A trial of Claude Opus 5.5 now returns a 400 for each greeting, even after the effort level is lowered. The line responsible in the Anthropic PHP SDK call is:

```php
thinking: ['type' => 'disabled'],
```

Disabled thinking has narrow support. Claude Opus 5 accepts it only when effort, the depth setting in `outputConfig:`, is `high` or lower, and returns a 400 when it is paired with `xhigh` or `max`. Claude Opus 5.5, Claude Opus 5.6 and Claude Sonnet 5.6 always think, so they return a 400 at every effort level.

To stay on Opus 5.5, the developer drops `thinking:` or sends the equivalent `['type' => 'adaptive']`. To keep thinking off, the site can remain on Opus 5 at `high` effort or below.